A cycling club's ride planner calls its own function to get a route-sheet link, and the link ends in a long access key. Claude reads the club's ordinary pages without trouble, but this address is refused every time.

The refusal comes from a safeguard in Claude Platform's web fetch tool, the server-run tool that retrieves webpages and PDFs. Claude cannot fetch a URL that appears to contain a credential, such as an API key or a password, unless that credential also appears in the system prompt or in the text of a user message. Here the key arrived only through the planner's function result, which is neither place.

The developer can supply a link without the key, or deliberately place that credential in the system prompt or user message text. The safeguard reduces data exfiltration risk but does not remove it, so web fetch still belongs in trusted environments or with non-sensitive data.